**Spotting and halting a job nobody signed off on**

An online grocer's merchandising tool uses an agent that can hand large jobs to many other agents. One morning a job that retags products starts without a manager's approval. The developer wants to show what is starting and give managers a way to halt it.

In Claude Managed Agents (beta), such a job is a workflow run, the execution of a program that the agent wrote to run many agents. As a run starts, the `workflow_run.created` event on the session's event stream shows its name, description, and phases, which are the run's named stages. The tool can display those three things right away. To stop a run, including one you didn't approve, ask the agent to stop it. The tool's stop button can therefore pass that request to the agent.